After your test requests go out, look for their Sealed Safety Data in your Google Cloud Storage bucket. With customer-owned storage in the Enterprise Frontier Safeguards (EFS) beta, that data lands in `<organization_id>/safeguards-data/slab/`. A listing that keeps ending in "One or more URLs matched no objects." is a matter for your Anthropic account team. To run the listing, swap the example values for the `bucket_name` and `organization_id` that you gave the apply command:

```bash
gcloud storage ls gs://acme-claude-retention/8a3f2c1e-5b7d-4e9a-a1c6-2f4e8d0b7c35/safeguards-data/slab/
```